A team lead asks an analyst to put a number of hours saved and a dollar amount into her summary of Claude Code use. She checks the report from the Receipts plugin and finds neither, and that is deliberate. The Receipts report gives no dollar figures, no "hours saved", and no breakdown of spend by activity. Its README explains that each of those "would be a guess dressed up as a measurement, and one bad number discredits the rest of the page." What remains, such as commits, PRs opened and each project's share of usage, is meant to survive someone pushing back on it. She presents those counts and tells her lead why the estimates are absent.